"Clear out old stored prompts nightly" appears on the task board of a team building a knitting pattern helper. The author figured that if Claude can reuse the stitch glossary between requests, copies of the text must be piling up somewhere.

That isn't how prompt caching on the Claude API holds data. Prompts and Claude's outputs are not stored. What exists is a set of KV (key-value) cache representations and cryptographic hashes, held in memory for the cache TTL, meaning the entry's lifetime, and promptly deleted after expiry. The TTL is 5 minutes by default, with a 1-hour option at additional cost, and each use of the cached content refreshes it. Expiry already performs the cleanup that the task describes.

Prompt caching is also eligible for zero data retention (ZDR), with restrictions applying to Covered Models.